Fakechat, the localhost web chat plugin for Claude Code, works without tokens and without any third-party service. It also has no access control. Its listing in the Claude plugin marketplace states all three points together: "No tokens, no access control, no third-party service." The plugin is intended as a test surface for the channel notification flow.